A short conversation on a Claude API message thread (the beta feature that stores a conversation server-side for a short time) can show no caching at all, even when caching was requested. The cause is the minimum cacheable length: the whole conversation plus `system` and `tools` has to reach it first. The request for per-turn caching itself is a top-level `cache_control` on every request of the thread, written in the Python SDK as:

```python
cache_control={"type": "ephemeral"},
```